Results from parallel subagents come back as structured JSON instead of prose in Anthropic's orchestration mode example (Claude API, Python SDK, `claude-opus-5-6`). Each report needs a `summary` of two or three sentences and a `findings` array. Every finding carries a one-sentence `claim`, the `evidence` that verified it (a file, line or command output), and a `severity` of `high`, `medium`, `low` or `info`. The custom tool that accepts this report, meant for a single task-ending call, is `report_findings`:

```python
"name": "report_findings",
"description": (
    "Report the final findings for your subtask. Call this exactly once, when you are "
    "done investigating; it ends your task."
),
```